An administrator of a Claude apps gateway who wants to see what was spent across a range of dates can get one total or a breakdown by developer, by day, or by identity provider (IdP) group. The group breakdown relies on a daily record of which IdP groups each developer belongs to, which gateways with `admin:` set retain for `admin.identity_retention_days`. Both pieces came with Claude Code 2.1.317 on November 3, 2026, and the spend is read from the admin API's cost report at `GET /v1/organizations/analytics/cost`.